It is late, and a first-year analyst has lost another full working day to spreading a company's financials, with a written profile of the company still due. He wonders whether those two chores have been shortened anywhere in practice.

Anthropic's case study on Crunched reports results for both. Crunched is an AI Excel analyst for Excel power users in finance and consulting. According to the case study, customers using it with Claude Sonnet 4.5 saw financial spreads that took 8+ hours fall to 1 hour, and company write-ups drop from 8 hours to 20 minutes. The case study presents these as workflows with dramatic improvements. The broader figure customers reported for Excel modeling tasks with Claude Sonnet 4.5 was over 50% time savings.